**Decision Guide: Changing a Dependency in the re:Invent 2025 Coding Agent Demo**

Anthropic's `riv2025-long-horizon-coding-agent-demo` repository is archived and receives no further updates. Anyone adapting its code can use these checks before changing a package or runtime version.

**Upgrading `claude-agent-sdk` (>=0.1.6)?** Check for breaking API changes first. The repository's `ONBOARDING.md` names this version as the likeliest source of breakage because the SDK is still early-stage software. It drives the core agent loop and tool invocation, and the hooks are registered there.

**Dropping the global npm packages?** Both have jobs. `@anthropic-ai/claude-code`, the Claude Code CLI, is required by `claude-agent-sdk`. The agent uses `aws-cdk`, the CDK CLI, for infrastructure tests with `cdk synth/test`. The Dockerfile installs both.

**Removing an OpenTelemetry package?** `aws-opentelemetry-distro` (>=0.13.0), known as ADOT, is required for `logger.info()` output to appear in CloudWatch. `opentelemetry-api` (>=1.20.0) propagates the session ID in traces.

**Touching a service client?** All AWS API calls, covering CloudWatch, SSM, Secrets Manager and CloudFormation, use `boto3` (>=1.28.0). `PyGithub` (>=2.8.1) handles issues, labels, comments and reactions. `bedrock-agentcore` provides the AWS Bedrock AgentCore runtime pieces `BedrockAgentCoreApp` and `PingStatus`.

**Lowering the Python version?** The Dockerfile base image pins Python 3.12. The `match` statement in `src/security.py` needs Python 3.10+.

**Building for another CPU architecture?** ARM64 is required, because AgentCore runs on Graviton. The Dockerfile detects the architecture when it downloads AWS CLI v2.

**Relying on a recent Node.js?** The Dockerfile installs Node.js via apt, which yields an old version from the Debian repos. The `frontend-scaffold-template` uses features compatible with Node 18+.